**`ports`, `methods`, and `path_patterns` when a Claude Tag entry switches action**

`ports`, `methods`, and `path_patterns` are fields inside the `match` object of a Claude Tag domain entry, a Bundle rule that allows or blocks requests. All three must accompany the new `action` in any update that switches the entry between allow and block. Without them, the Claude Tag API (beta, Claude Enterprise organizations only) returns `400` with no error code. This body turns an allow entry into a block entry for every request to its hosts:

```json
{
  "match": {"ports": null, "methods": null, "path_patterns": null},
  "action": {"type": "block"}
}
```